A slide at a wine retailer shows the original prompt for its Claude-powered pairing assistant at 88% and the newest prompt at 64%. The first number came from all 250 test cases and the second from the 40 most informative ones, so the apparent drop means nothing.

A trimmed eval set and the full set are different populations and must never be mixed in the same comparison. When an eval is cut to its top K discriminating cases, the schedule is:

1. Run the K cases in every iteration round, comparing rounds only on those K.
2. Run the full set once on the baseline, the app before changes.
3. Run the full set once on the winner at the end to confirm the result.

The slide should compare the two full-set runs with each other.